Yusuf handles desktop support at a university department. He changed what Cowork events should contain, and most machines complied, but a few rarely updated lab computers carry on as if nothing happened.

Outdated apps are the likely cause. Each content setting in Cowork monitoring (OpenTelemetry export on Team and Enterprise plans) requires a minimum Claude Desktop version, and an earlier version ignores that setting:

- The `otlpContentCapture` device key, for a session on the user's computer: 1.15962.0
- The same key, for a session that runs in the cloud: 1.22209.3
- The organization's **Content capture** checkboxes, for a session on the user's computer: 1.26832.0

A lab computer on a version below 1.26832.0 ignores the checkboxes for its local sessions. Updating every machine to 1.26832.0 or later meets all three minimums.